**Following one prompt through its API calls and tool runs**

A single prompt in Claude Code can set off API requests and tool executions. To see which of them came from which prompt, a team needs telemetry that connects them to each other. Claude Code offers this as OpenTelemetry spans that tie each prompt to the work it caused. The feature is called distributed tracing. It is in beta, and because it starts disabled, a default Claude Code setup produces no traces.